**Q: I keep seeing `/analyze-option-vol` mentioned. What is it, and where does it come from?**

It is a command in the LSEG Financial Analytics Plugin, a partner-built plugin in Anthropic's anthropics/financial-services GitHub repository. Given an underlying asset, such as an index or a currency pair, the command analyzes its volatility environment in three ways. It generates the volatility surface, prices options with full Greeks (the sensitivities such as delta and vega), and compares implied volatility with realized volatility. The data and calculations come from LSEG's volatility surface, option pricing and historical data tools. `/analyze-option-vol` is one of eight workflows in the plugin, each of which combines several LSEG MCP tool calls into one analysis.